An engineer can finish every code edit for a Claude Opus 4.8 to Claude Fable 5.2 migration and still have one task left that lives outside the code. Organizations with a particular commitment need a separate capacity plan for the traffic that they move, because the feature behind that commitment works with Claude Opus 4.8 but not with Claude Fable 5.2. The feature is Priority Tier, and the planning step applies to any organization that has a Priority Tier commitment.